**I'm new to Zoom Contact Center and trying to figure out what I can actually call on the Campaign SDK from my page. Is there a short list somewhere?**

Yes. The Zoom plugin in Anthropic's knowledge-work-plugins repository has a Contact Center Web Reference Map, and it names eight Campaign SDK methods:

- `open()`
- `close()`
- `show()`
- `hide()`
- `endChat()`
- `waitForInit()`
- `waitForReady()`
- `updateUserContext()`

The first four share their names with Campaign SDK events, since `open`, `close`, `show` and `hide` appear in the map's event list as well. The remaining four, `endChat()`, `waitForInit()`, `waitForReady()` and `updateUserContext()`, are listed only as methods. The map does not describe what each method does, but it links Zoom's web SDK reference at https://developers.zoom.us/docs/contact-center/web/sdk-reference/.